Opus, Sonnet, Haiku, Fable and Mythos are the five model families with support for Claude vision, the image-input feature. Opus has seven supported IDs: `claude-opus-5-6`, `claude-opus-5-5`, `claude-opus-5`, `claude-opus-4-8`, `claude-opus-4-7`, `claude-opus-4-6` and `claude-opus-4-5-20251101`. Sonnet has four: `claude-sonnet-5-6`, `claude-sonnet-5-5`, `claude-sonnet-5` and `claude-sonnet-4-6`. Mythos also has four: `claude-mythos-5-2`, `claude-mythos-5-1`, `claude-mythos-5` and `claude-mythos-preview`. Fable contributes `claude-fable-5-2`, `claude-fable-5-1` and `claude-fable-5`, while Haiku contributes `claude-haiku-5-5` and `claude-haiku-4-5-20251001`.